**Decision guide: an incognito chat or a chat with memory off in the Claude apps**

Two options keep a conversation out of Claude's memory, the set of topics that Claude saves from your chats and reuses later. They differ in whether the chat itself is kept.

| | Chat with memory off | Incognito chat |
|---|---|---|
| How to start it | "Memory" in the "+" menu, before the first message | Ghost icon in the upper right corner of a new chat outside a project |
| Saved to memory | No | No |
| Kept in chat history | Yes | No |
| Found by past-chat search (paid plans) from other conversations | Yes | No |

Choose **memory off** when you want Claude to answer without what it remembers about you, but you expect to reopen the chat. Claude also doesn't search your past chats from inside such a chat, and memory stays on for the rest of your account. The option is available on the web, Claude Desktop, and the latest version of Claude Mobile.

Choose **incognito** when you want a temporary conversation that stays out of your history. Free, Pro, Max, Ultra, Team, and Enterprise users all have it. Close the incognito chat when you want Claude to resume remembering. On Team and Enterprise plans, incognito chats still appear in standard data exports and follow the organization's data retention policies.

The "+" menu entry works in one direction only, which is turning memory off. It is absent in incognito chats, when memory is already off for your account or organization, and when your plan doesn't include memory.

A third case follows from what happens in the chat. After Claude has used your linked accounts in Personal Finance in a chat, it is designed not to save anything from that chat to memory or search that chat later.